**Writing a self-hosted Agent Proxy request hook in Go. Any parsing pitfalls?**

Parse the request the same way the self-hosted Agent Proxy forwards it. The hook, the executable named `request`, gets an HTTP/1.1 request on standard input, and three rules apply in any language:

- Read the input as bytes.
- Split lines at CRLF only.
- Split the request line at the ASCII space only.

For Go specifically, parse the query with `url.ParseQuery`. If that call returns an error, block the request rather than continuing with whatever was parsed. A hook blocks by exiting with code 2, which gives the session a 403.